**Learning why a test span never arrived**

During an on-call shift, Amara notices that nothing is showing up in her team's tracing backend. She could guess at causes one at a time, but she would prefer a stated reason that she can put in the incident notes.

She calls the Claude API's Test a Telemetry Destination endpoint, which is in beta: `POST /v1/organizations/telemetry_destinations/{destination_id}/test`. The endpoint makes one attempt, with no retries, to send a span named `anthropic.test` to the destination.

The request comes back with HTTP 200, but the `result` in the body has the type `failure`. This object, `BetaTelemetryDestinationTestFailure`, means that the test span was not delivered, and the reason is given in `error`. Amara copies `error` into her notes and starts her fix from there. Before retesting the same destination, she allows 10 seconds to pass, as a quicker request may get status 429.